**Reference card: availability and request format for workload authorization grants**

A workload authorization grant is the JWT that Anthropic exchanges at your OAuth token endpoint so that an agent in Claude Managed Agents can call your MCP server.

**Availability**

- Status: beta on the Claude API, with the Managed Agents beta header `managed-agents-2026-04-01`.
- Access: by request. Submit https://claude.com/form/workload-authorization-grants to test your server.
- Zero data retention (ZDR): not eligible, apart from self-hosted Managed Agents under Legacy ZDR. Session transcripts persist until you delete them.

**Some of the supported models**

| Family | Model IDs |
| --- | --- |
| Fable | `claude-fable-5-2` |
| Mythos | `claude-mythos-5-2`, `claude-mythos-preview` |
| Opus | `claude-opus-5-6`, `claude-opus-4-8`, `claude-opus-4-5-20251101` |
| Sonnet | `claude-sonnet-5-6`, `claude-sonnet-4-6` |
| Haiku | `claude-haiku-5-5`, `claude-haiku-4-5-20251001` |

**The token request**

Anthropic sends a `POST` with `Content-Type: application/x-www-form-urlencoded`. A sample body:

```
grant_type=urn%3Aietf%3Aparams%3Aoauth%3Agrant-type%3Ajwt-bearer&assertion=eyJhbGciOiJFUzI1NiIs...&resource=https%3A%2F%2Fmcp.example.com%2Fmcp&scope=tickets%3Aread
```

| Parameter | Content | What your server does |
| --- | --- | --- |
| `grant_type` | `urn:ietf:params:oauth:grant-type:jwt-bearer` | Treats the request as a JWT bearer grant |
| `assertion` | The grant JWT | Verifies its header and claims |
| `resource` | The value from your protected resource metadata | Confirms that it identifies an MCP server this customer may use |
| `scope` | Requested scopes, such as `tickets:read` | Confirms that the caller is allowed them |

Customers learn which scopes to request from you, the operator of the authorization server. A request can still arrive with no `scope` at all. In that case, check that the caller is allowed your default scope before issuing a token.